A genealogy website uses Java to have Claude transcribe parish records. The app fetches its key from its own settings store, but a different key is exported on the shared server, and the developer recalls requests once going out with the server's key.

That could happen with Java SDK v2, where a key or token found by `fromEnv()` might be sent in addition to the one set in code, or in its place. Java SDK v3 removes the overlap:

```java
AnthropicClient client = AnthropicOkHttpClient.builder()
    .fromEnv()
    .apiKey(apiKey)
    .build();
```

This client uses `apiKey` alone. When a credential is set on the builder, `fromEnv()` takes none from the environment or from a profile on disk, whether it is called before or after. It supplies a credential only when the builder has none.